**We have six agents that all need the same MCP server. Is the workload authorization grant setup a one-time job for whoever runs our self-hosted Claude Managed Agents server?**

Only partly. The operator configures the server once per MCP server, but giving access is the agent developer's job, and it's repeated for each agent that calls that MCP server. Workload authorization grants (WAG, in beta) let your server obtain an OAuth access token per agent. For each of your six agents, work through these steps in order:

1. Declare the MCP server on the agent.
2. Get the authorization server to allow that agent.
3. Create a vault and add a `wag` credential.
4. Check the response from creating the credential.